**Q: As the caller in a Claude Platform federated exchange, how much say do I get over the token's identity and its OAuth scope?**

The federation rule settles both. In Workload Identity Federation, the minted token acts as the rule's target service account, and the `scope` field of the `POST /v1/oauth/token` response reports the OAuth scope that the matched rule granted.

The `service_account_id` request field, and its SDK counterpart `ANTHROPIC_SERVICE_ACCOUNT_ID`, can look like a selector, but it doesn't choose the account. It is optional, and if you do provide it, the value must be the `svac_...` ID of the account that the rule already targets. Naming some other service account there won't switch the token to that account.